**Briefing: Semgrep Guardian in the Claude marketplace**

Semgrep Guardian is a plugin offered through the Claude marketplace on claude.com. Its listing is at https://claude.com/marketplace/plugins/semgrep-guardian, and it describes the plugin in one sentence: "Semgrep Guardian: Scans agent-generated code for security vulnerabilities."

*What it examines.* The plugin's subject is agent-generated code, meaning code written by an AI agent rather than typed by a person. The listing names this kind of code as the thing Semgrep Guardian scans.

*What it looks for.* The scan is aimed at security vulnerabilities, which are weaknesses in code that an attacker could exploit. Security is the purpose the listing gives for the plugin.

*How it is labeled.* The marketplace entry for Semgrep Guardian carries the mark "Anthropic verified." The label appears with the plugin's one-line description.

In summary, the listing establishes four things about Semgrep Guardian: it is a plugin, it is found in the Claude marketplace, its job is to scan code produced by agents for security vulnerabilities, and its entry is marked "Anthropic verified."